**A follow-up request blocked a pending server tool**

An assistant response from the Claude API includes a `server_tool_use` or `mcp_tool_use` block with no result block, so that server tool has yet to run. The next request can stand in its way. To learn how, read the error text first for a sign that the tool is no longer defined. Failing that, see whether the prior `stop_reason` was `tool_use`, and then whether it was `pause_turn`, stopping at the first match. The error involved contains `was found without a corresponding ... block`.